**My calendar is packed with team standups and one-on-ones with my manager. If I connect it, won't the Common Room weekly brief be full of those too?**

No. With a calendar connected, the Common Room plugin's `weekly-prep-brief` skill tells Claude to fetch meetings through the `~~calendar` connector for the next 7 days, or for a range you specify, and then keep only external meetings, meaning those with attendees from outside your organization. Internal-only meetings, one-on-ones with colleagues and recurring internal syncs are discarded. For every external meeting that remains, Claude is instructed to note the company, the date and time, and the names and emails of the external attendees.